**Calculated fields listed by instrument-data-to-allotrope**

`instrument-data-to-allotrope`, a skill in Anthropic's bio-research plugin, lists fields that are commonly calculated rather than raw, grouped by instrument type:

- Cell counter: viability % and dilution-adjusted cell density values
- Spectrophotometer: concentration (from absorbance) and the 260/280 ratio
- Plate reader: concentrations from a standard curve and %CV (percent coefficient of variation)
- Electrophoresis: DIN/RIN (DNA and RNA integrity numbers), region concentrations and average sizes
- qPCR: relative quantities and fold change